**Moving or resizing a PowerPoint shape in XML**

To change where a shape sits or how large it is, the pitch-deck skill of Anthropic's Pitch Agent plugin (anthropics/financial-services) points to two elements. Position comes from `x` and `y` on `<a:off>`, and size from `cx` and `cy` on `<a:ext>`, all in EMUs.

```xml
<a:xfrm>
  <a:off x="3000000" y="2500000"/>
  <a:ext cx="400000" cy="600000"/>
</a:xfrm>
```

That `<a:xfrm>` block lives inside `<p:spPr>`. Its sibling `<p:nvSpPr>` groups `<p:cNvSpPr/>`, `<p:nvPr/>` and an identifier such as `<p:cNvPr id="12" name="Chevron"/>`, whose ID no other shape on the same slide may share. The element wrapping both `<p:nvSpPr>` and `<p:spPr>` is `<p:sp>`.